**Are cache writes free in Claude API prompt caching?**

*My assumption was that putting tokens into the prompt cache costs nothing extra, and that cache reads have one flat discount everywhere. Is that right?*

Neither part holds. Each of the three input counts in `response.usage` (as named in the Claude API TypeScript SDK) is priced differently. Tokens written to the cache, reported as `cache_creation_input_tokens`, cost about 1.25x, so a write carries a premium. Uncached tokens, reported as `input_tokens`, are billed at full price. Tokens served from the cache, reported as `cache_read_input_tokens`, are discounted, but the price of a cache read differs by model. When estimating spend, use the cache read price of the specific model you call instead of one figure for all models.